The Course Quiz is the only quiz in the Claude Academy course "AI Capabilities and Limitations", and it is labeled "Quiz 1 of 1". Its listed length is 8 minutes. In the course sequence, the lesson before it is "Next Steps" and the item after it is the completion badge.